**How a Claude apps gateway handles `attributionProject`**

`attributionProject`, the Claude Code setting for usage attribution, is treated differently in a Claude apps gateway session, where it can hold a billing group. The gateway gets the value even when the environment variable `CLAUDE_CODE_ATTRIBUTION_HEADER` is `0`. Before the gateway forwards the request, it removes the value. Claude Code also skips the Project ID check in a gateway session.